**Q: Where can I use Claude's code execution tool? Is it still experimental on the cloud platforms?**

The code execution tool, which gives Claude a sandboxed container for Bash commands and file operations, is stable on four platforms:

- Claude API
- Claude Platform on AWS
- Claude Models on Google Cloud (Anthropic managed)
- Microsoft Foundry (hosted on Anthropic)

One model has its own platform list. If you use Claude Mythos Preview (`claude-mythos-preview`), code execution is supported on the Claude API and Microsoft Foundry, so plan around those two for that model.